Five to ten minutes is the time allotted for setting up access to a language model, whether Claude or another one, before hands-on practice begins. The setup is needed because learners apply the material by working with the model directly from lesson to lesson. This requirement belongs to Claude Academy's course for small business owners, "AI Fluency for small businesses".